**Q: We've wired an LLM into our Zoom chatbot and it seems to work in a quick demo. What does the Zoom plugin suggest we verify before calling it done?**

The Zoom plugin's "AI-Powered Team Chat Bot with LLM Integration" use case, in the anthropics/knowledge-work-plugins repository, has a seven-item testing checklist. Four items concern what users see: the bot responds to natural language queries, it can create meetings from chat commands, meeting details are sent back to Team Chat, and buttons trigger the appropriate actions.

The remaining three are that LLM intent parsing works correctly, that failed API calls have error handling, and that multi-turn conversations are supported. Intent parsing is the step where the bot reads the language model's response to decide what to do, such as creating a meeting or sending a text reply.